An afternoon spent hunting for a switch turned up nothing. The developer of a fantasy-football advice bot on Claude Haiku 5.5 wants Claude to build on last week's lineup reasoning, and he can't find a setting that turns this on.

No such switch is needed. Preserved thinking, which determines which thinking blocks from earlier turns the model can use, is always on in the Messages API and always on in Managed Agents for any model that has it. Only select models do, and Claude Haiku 5.5 is one of them. His part is to send assistant turns back exactly as the API returned them and only add to the conversation. Usable blocks stay in context and are billed as input. Because the feature is always on, editing `system`, `tools` or an earlier message fails the prefix check and can produce a 400 error.